`mcp.NewBetaTool(mcpTool, session)` converts one MCP server tool into an `anthropic.BetaTool` for the beta tool runner in the Claude API Go SDK. It comes from `github.com/anthropics/anthropic-sdk-go/v2/mcp`. Below, `session` is an open MCP session and `params` holds the message request parameters.

```go
var tools []anthropic.BetaTool
for mcpTool, err := range session.Tools(ctx, nil) {
    if err != nil { log.Fatal(err) }
    tool, err := mcp.NewBetaTool(mcpTool, session)
    if err != nil { log.Fatal(err) }
    tools = append(tools, tool)
}
runner := client.Beta.Messages.NewToolRunner(tools, anthropic.BetaToolRunnerParams{BetaMessageNewParams: params, MaxIterations: 5})
```